**Stage-by-stage pricing in a measured latency search**

The price of a measured latency search, which weighs many changes to a Claude API workload on an eval, is revised as data arrives. The first figure uses token counts from logs or code, read against the current Models Overview and Pricing documentation, and is labeled an estimated range. Once the baseline (the current setup) has run, its measured cost per request replaces that estimate for the baseline. The plan is then re-priced from what each stage actually cost, and it states whether dollars or minutes is the limit that binds.